**Briefing: Anthropic's longer-term agenda for security defenders**

Anthropic published "Seven security projects for defenders to start now" on December 18, 2026. The author, Anthropic Cybersecurity Lead Michael Moore, describes seven longer-term projects that security teams should begin now so that they keep hardening against AI-enabled attacks.

**Place in the series.** The article follows the first post in Anthropic's series "Giving defenders the advantage." That earlier post covered six steps defenders can take right away to find and close security gaps, most of them within a security team's reach in days or weeks. The December article turns to work that needs more investment.

**Why now.** Moore says that none of the seven projects is a new idea. What has changed, in his account, is how much time defenders have when something goes wrong. As evidence he cites Anthropic's September threat intelligence report, which described a compromise that began with one stolen developer token and reached full administrative control of a cloud environment in roughly three hours.

**Cost.** The projects take time and budget, and many need buy-in from teams outside security. Moore acknowledges that most security teams are already deep in fixing vulnerabilities and that a list of multi-quarter projects may feel daunting. His answer is that, in Anthropic's experience, AI can now take on much of the work that used to stall projects like these.

**The first four projects.**

1. Build observability that agents can use.
2. Build an evergreen estate map.
3. Design infrastructure for resilience and flexibility.
4. Shorten vulnerability and patch timelines.

Each project in the article comes with a first step that a team can take now, and Moore says each makes routine work easier once it is in place.